An engineering director at a logistics company is briefing his team before they commit to the Model Context Protocol (MCP). One slide asks who picks the people with final technical say, and who settles it when they disagree about how the project is run.

The answer comes from SEP-2148, the MCP Contributor Ladder, a Specification Enhancement Proposal created 2026-01-15 and kept as the record of the design as accepted. It assigns those duties to the Lead Maintainer. A Lead Maintainer carries every responsibility of a Core Maintainer, the role with final decision-making authority over MCP's technical direction. Three duties come on top: appointing and removing Core Maintainers, holding final authority on contested governance decisions, and setting project-wide strategic direction. The director can therefore write "Lead Maintainer" against both questions on his slide.